**SEP-2484: exempt Standards Track SEPs**

SEP-2484 (created 2026-03-27) does not apply its conformance test requirement to every Model Context Protocol (MCP) Standards Track proposal. Those with no observable protocol behavior, that is, nothing a conformant peer can detect, are exempt. Three examples are given: documentation-only clarifications of existing behavior, schema annotations that change neither validation nor runtime behavior, and security recommendations that describe implementation hardening rather than wire-level requirements.